Ingrid is adding a small label to her team's admin screen at a furniture retailer, showing who sent each request to their AI assistants on AWS. She wants to know which cases her code must handle and what to do with a surprise value.

The beta Claude Managed Agents API for Amazon Bedrock describes the caller that made a request with the union `BetaManagedAgentsCallerIdentity`. It has four members:

- `BetaManagedAgentsPersonActor` for a person
- `BetaManagedAgentsRoleActor` for an IAM role
- `BetaManagedAgentsIAMUserActor` for an IAM user
- `BetaManagedAgentsRootUserActor` for an AWS account's root user

Anthropic's API reference adds an instruction for anything else: "Treat a `type` you don't know as an unknown caller." Ingrid writes four branches plus a default that labels the caller as unknown.